**Q: We run Claude on Amazon Bedrock. A colleague built computer use with the SDK's computer toolset on the Claude API. Will the same setup carry over unchanged?**

Not as of October 2026. At that date, the computer toolset (a beta class in the Anthropic Python and TypeScript SDKs) is available on the Claude API and on Claude Models on Google Cloud (Google managed). Amazon Bedrock, Microsoft Foundry and Claude Platform on AWS have the earlier beta versions of the computer use tool. Those versions take a different `tools` entry, and they need a beta header, which is a request header that turns on a beta feature. On Bedrock, you would use that earlier `tools` entry and send the header.